Lena builds MCP Apps and wants two copies of the MCP Inspector's web client running side by side. She changed the UI port for the second copy, yet it has other listeners that would collide with the first.

The MCP Inspector web backend has two ports for MCP Apps. The sandbox listens on `MCP_SANDBOX_PORT`, default `6275`. The app-origin server, used by MCP Apps that declare `_meta.ui.domain`, listens on `MCP_APP_ORIGIN_PORT`, default `6278`. For either one, `0` asks the operating system for a free port:

```bash
CLIENT_PORT=7000 MCP_SANDBOX_PORT=0 MCP_APP_ORIGIN_PORT=0 mcp-inspector --web
```

An old script of hers also sets `SERVER_PORT`. That was v1's proxy port. It is now only a fallback for the sandbox port, used when `MCP_SANDBOX_PORT` is unset or invalid, so her valid `0` overrides it.